**Q: Someone handed me a dataset I've never seen. Should I start writing queries right away, or is there a better first move in Anthropic's Data Analyst plugin?**

The plugin's `/explore-data` skill is suggested for exactly this situation. Its tips say that if you are exploring a new dataset for the first time, the command "gives you the lay of the land before writing specific queries." It generates a data profile for a table or uploaded file, covering the data's shape, quality and patterns. The usage is:

```
/explore-data <table_name or file>
```

A table name works when a data warehouse MCP server is connected. A file can be CSV, Excel, Parquet or JSON. With that overview in hand, you then write your specific queries.